A craft-supply retailer plans two Claude projects: a data-analysis helper for its buyers and a pattern-suggestion chat for the public website. The first draft puts both in one AWS account. A third idea, an internal coding helper, is headed for an empty Azure subscription.

Two prerequisites for linking in Anthropic's Verification Portal change this draft. If you have both internal use and customer use, keep them in separate cloud accounts. Internal use means assistants, coding help or data analysis for you or your team. Customer use means a product or service that people outside your business use, even a free one. The buyers' helper and the website chat therefore belong in different accounts.

The second prerequisite is specific to Azure: a Claude model has to be deployed in Microsoft Foundry in the subscription already. The retailer deploys one first and links the subscription afterward.